A freelance copywriter delivers a product page containing a dozen selling points, and the client's lawyer wants each one judged separately instead of a single yes or no. The marketing-claims-review skill, in the `product-legal` plugin of Anthropic's claude-for-legal repository, is structured that way. It tells Claude to extract every claim in the copy and classify each as puffery, factual, comparative, implied or absolute.

For every claim that is not puffery, Claude is to run a substantiation check, looking at the evidence the claim needs, and suggest a fix. A line such as "Saves 5 hours per week", for example, is a specific factual claim, and the skill looks for a study or customer data with a disclosed sample. The output goes claim by claim with a call on each, and includes a suggested revision if the copy is short enough.